**Q: What do teams measure to show agentic coding is paying off?**

Anthropic's guide "Scaling agentic coding across your organization" lists six ways that teams measure the impact of agentic coding:

1. Sprint throughput
2. Time-to-completion
3. Migration acceleration
4. Developer satisfaction surveys
5. Onboarding speed
6. Cross-team collaboration

The list appears in the guide's chapter on measuring ROI (return on investment), where it is offered as a set of quantitative and qualitative approaches that go beyond counting lines of code. The six items cover feature delivery speed, task duration, moves off legacy codebases, how developers spend their time, new hires' time to productivity, and how much others rely on developers to prototype and test products.